**Image padding in Claude vision**

Padding is the step in which Claude extends an image on its bottom and right edges up to the next multiple of 28 pixels. It applies to every image sent to the Claude API, whether or not it was resized, and the added area holds no content. An image at 924×1307 becomes 924×1316. Coordinates must always be normalized or rescaled by the resized dimensions. Dividing by the padded ones scales every coordinate by a small amount.

```python
# Python: 924x1307 is the resized size, 924x1316 the padded size
x_norm, y_norm = x / 924, y / 1307
```